A nightly script at a small agency starts Claude Code with a short list of permitted tools, each typed as its own word after the flag. One morning Tomás finds that the run never began: the launch stopped before any work was done.

Claude Code 2.1.333 (November 30, 2026) changed how `--allowedTools` and `--tools` treat their arguments. Some lists given as several values now stop the launch. The fix is to pass the whole list as one value, in quotes and separated by commas:

```
claude --allowedTools "Read,Edit,Write"
```

The advice covers both flags, so Tomás also checks his scripts for `--tools` lists spread over several values and rewrites them as a single value. Running `claude --version` tells him whether a given machine is on 2.1.333 or later.